**Meeting minutes: latency planning for a tutoring product on the Claude API**

*Item 1: how long the list should be.* Mei brought a spreadsheet of every latency lever she could find, a lever being any change that might shorten the wait. The group agreed to choose by workload shape, that is, by where the wait falls in this product. Most levers will not earn a place on any single workload, and a few entries with a reason each are more useful than a complete inventory. Omar wanted structured outputs included because he is keen to try them. A developer's interest is enough reason to add a lever or to drop one, so it was added.

*Item 2: streaming.* The student chat does not stream, and students watch the answer arrive. Streaming was added for that path, with the note that it shortens the wait people feel more than the total time. It will not be pursued for the worksheet generator, whose output nobody watches.

*Item 3: the first request after a quiet spell.* Pre-warming, a longer cache duration and keep-alives fit this pattern, and all three are billed. Mei suggested deleting them to keep the plan simple. Decision: they stay, each marked as costing more. Hiding a paid lever that fits is as much an error as promoting it. Wherever the plan states prices, theirs will appear, taken from current pricing.

*Item 4: complaints about very slow sessions.* Omar noted that slow outliers are a separate problem from a slow typical reply, since different levers move each. No lever will be picked for these sessions until their cause is known.

*Actions.* Omar investigates the slow sessions. Mei cuts the list and writes one reason per entry.